**I'm starting the RAG part of Claude Academy's "Building with the Claude API" course. What's the overall sequence I'll be coding?**

The course builds retrieval-augmented generation (RAG) in five steps:

1. Chunk the text by section.
2. Generate an embedding, a numeric representation of text, for each chunk.
3. Create a vector store and add each embedding to it.
4. Generate an embedding for the user's question.
5. Search the store to find the most relevant chunks.

Steps 1 to 3 work on the document, and steps 4 and 5 work on the question. The course's Python example runs this sequence against report.md, a fictional sample report, using the course's helpers `chunk_by_section`, `generate_embedding` and `VectorIndex`.